**Can I auto-recover from a rename error, or do I have to query GitHub?**

*Our automation stalls whenever Update Bundle Repositories in the Claude Tag API comes back with `400` and `repository_renamed`. I'd love to handle it without a human.*

The error response already carries what you need. Its `error.details.current_names` field maps every former name to the repository's current name. If `acme/api` became `acme/api-v1`, the field maps `acme/api` to `acme/api-v1`.

Replace the former names in your saved list with the current ones, then send the list again. Send it in full: the refused request stored nothing, and an update removes any entry left out of a list that it includes. The Claude Tag API is in beta and restricted to Claude Enterprise organizations.